**Claude Desktop bootstrap sign-in works, then refresh fails about an hour later**

*We put `api://CLIENT_ID/.default` in `scopes`, which I thought was the right way to write it. The first login is fine, but after roughly an hour the silent refresh dies with `AADSTS90009`. Why?*

That scope format is the likely cause. With Entra ID, a silent refresh failure at around the one-hour mark with `AADSTS90009` suggests that `scopes` in Claude Desktop's `bootstrapOidc` key uses the `api://` form. Switch to the bare-GUID form:

```
Fails on refresh:  api://CLIENT_ID/.default
Use instead:       CLIENT_ID/.default
```

Substitute your app registration's client ID for `CLIENT_ID`. `bootstrapOidc` holds the identity provider settings for signing in to your bootstrap server, and it is set in the MDM profile or the local configuration file.